A legal-tech developer is reading through the law-student plugin in Anthropic's claude-for-legal repository. She wants to know how a session should finish once a student has received an analysis of old finals, so the student isn't left wondering what to do next.

The exam-forecast skill tells Claude to end with the next-steps decision tree, a set of options defined under `## Outputs` in the plugin's CLAUDE.md configuration file. That tree has five default branches: draft the X, escalate, get more facts, watch and wait, and something else. The skill calls them "a starting point, not a lock-in" and tells Claude to customize the options to what it just produced, which here is an exam forecast.

The choice stays with the user. In the skill's words, "The tree is the output; the lawyer picks."